An admin who set up a Claude connector to authenticate through the company's identity provider isn't tied to that decision, and neither is one who let Claude sign members in. Returning to the same setup screen lets the admin change it. The two methods can't serve one connector simultaneously, because only one is active per connector. Under Enterprise-managed auth on Team and Enterprise plans, this choice is called the identity source, and the options are IdP-managed (generally available) and Claude-issued (beta).